A team lead, Farah, is writing a cheat sheet for colleagues who use Claude Code with Jira and Confluence. She wants the exact names of the ready-made commands for their recurring chores.

The Atlassian MCP plugin provides these as skills, each named with a leading slash. According to its Claude marketplace listing, the available skills include:

- `/capture-tasks-from-meeting-notes`, which extracts action items and creates assigned Jira tickets
- `/spec-to-backlog`, which converts Confluence specs into structured Jira backlogs
- `/generate-status-report`, which creates and publishes project updates
- `/search-company-knowledge`, which queries internal documentation
- `/triage-issue`, which categorizes and prioritizes issues

Farah copies these five names onto her sheet and adds a line at the top saying that the plugin is used after connecting an Atlassian Cloud account.